# Decision Guide: Is the Cloudflare Worker Variant the Right Starting Point?

Among the self-hosted sandbox demos in anthropics/claude-quickstarts, the one in `managed-agents/self-hosted-sandboxes/cloudflare-worker/` runs managed-agent sessions without a container. It shares its overall flow with the `cloudflare-containers` variant (webhook, drain the queue, one runner per session), but its runner is a Durable Object that calls `client.beta.sessions.events.toolRunner()` from the TypeScript SDK. Three questions settle whether it fits a project.

**Does the agent need a shell?** If so, pick another variant. Here `bash` only returns a "not available" stub, and the README recommends the Containers, Vercel, Modal or Daytona variant for a real shell. The tools that do work are `read`, `write`, `edit`, `glob` and `grep`, all acting on a `Map<string, string>` that stands in for a filesystem.

**Must the agent's files last?** If so, this variant is also the wrong choice. The map is kept in the Durable Object's memory and disappears when the object is evicted. The README says to treat the variant as a reference for the runner API and not as somewhere to keep work.

**Do you want to see how the lower-level runner is used as a library?** That is the purpose of the demo. It is the usage reference for `SessionToolRunner`, with which you pass your own tools and your own code is responsible for the work item's heartbeat and force-stop.

The higher-level alternative is `EnvironmentWorker`, which composes all of those pieces for you. It is not an option inside a Worker, because it pulls in the Node-only `agent-toolset/node` module, and a Cloudflare Workers isolate cannot run that module.